Seeing what an AI agent was thinking or doing during a conversation or a piece of agentic work calls for a record of its activity. Such records are called agent traces, and the Meko plugin listed in the Claude marketplace keeps them. Meko's listing says the traces are held in a visual portal, where users can look at them.